**I assumed that connecting Claude API spans to my own OpenTelemetry trace only works with the official Anthropic SDK. Our Ruby code uses a different HTTP client. Are we stuck?**

You aren't. When Ruby code calls the Claude API without the Anthropic SDK, whether over raw HTTP or through another client, you make the connection yourself. Inject the trace context of the active span, meaning the information that identifies the span your code is currently in, into the request headers:

```ruby
OpenTelemetry::Trace::Propagation::TraceContext.text_map_propagator.inject(headers)
```

The `headers` variable holds the headers of the request you are about to send to the Claude API. Run the line while your own span is active, then send the request with those headers so the API span connects to your application's trace.